Getting a sublease summary from Claude Opus 5.6 in Python takes a request and a read. The role of real estate legal analyst goes in the `system` parameter, while the summarization prompt, including the agreement's text, goes in a user message. Afterward, `next()` picks the first text block from `response.content`. The Anthropic Python SDK method that makes the request is `client.messages.create()`.

```python
import anthropic

client = anthropic.Anthropic()


def summarize(prompt, model="claude-opus-5-6", max_tokens=16000):
    response = client.messages.create(
        model=model,
        max_tokens=max_tokens,
        system="You are a legal analyst specializing in real estate law, known for highly accurate and detailed summaries of sublease agreements.",
        messages=[{"role": "user", "content": prompt}],
    )
    return next(block.text for block in response.content if block.type == "text")
```